Meeting context can be added to Claude from transcripts and notes through a plugin in the Claude Marketplace on claude.com. The plugin that does this is Krisp. Transcripts and notes are the two kinds of meeting material its listing names as the way that context reaches Claude.